At most 20 items come back per page when a list operation on the Claude API's beta memory endpoints is asked to include the content of what it lists. For example, 50 memories listed with their content cannot fit in one page. The setting tied to this limit is the value `full` of the `view` query parameter, which a list request must set itself because its default is `basic`.